**Two settings ending in `lifetime_seconds`. Which controls what?**

*My AKS federation setup for the Claude API has one lifetime on the issuer and another on the rule. Is one redundant?*

No, they apply to different tokens. With Entra Workload Identity on AKS, the pod presents a Microsoft Entra token and receives an Anthropic access token in return.

- `max_jwt_lifetime_seconds` belongs to the federation issuer, the record that registers your Entra tenant with Anthropic. It caps how long the incoming Entra token may live, measured as `exp` minus `iat`.
- `token_lifetime_seconds` belongs to the federation rule, which matches the token's claims to a service account. It sets the lifetime of the Anthropic access token that the exchange returns. The documented example uses `600`.

The Anthropic SDK refreshes that access token for you.